The primary owner role in Claude Enterprise is the one that enables the Compliance API. A single action by the primary owner turns the Compliance API on for every linked organization at once, so the linked organizations are not enabled one by one. Centralized Management changes who holds this responsibility: under that arrangement, a parent organization owner enables the Compliance API.